**`cache_read_input_tokens` and related fields during a Claude multi-turn chat**

`cache_read_input_tokens`, in the usage of a Claude Messages API response, counts the conversation up to the previous turn when multi-turn prompt caching is set up properly. Two companion fields cover the rest. `cache_creation_input_tokens` holds the tokens in the new assistant and user turns, and `input_tokens` holds the tokens in the new user message, a minimal number. With the Python SDK, where `response` is the result of `client.messages.create`, this line prints them:

```python
print(response.usage.model_dump_json())
```